Finding a page and reading a page are split between two tools in Claude Managed Agents. When the agent has a topic and needs to discover relevant pages, the tool is `web_search`. When it has a URL and needs the content there, the tool is `web_fetch`. A job that only reads URLs can enable one and leave the other off in `agent_toolset_20260401`:

```json
{
  "type": "agent_toolset_20260401",
  "configs": [
    { "name": "web_fetch", "enabled": true },
    { "name": "web_search", "enabled": false }
  ]
}
```